Inheriting the code for a karaoke bar's trivia-night generator, a contractor finds a dated string in the request setup: `managed-agents-2026-04-01`. It looks like a leftover build stamp, and he is tempted to remove it. The generator has an agent polish question sets until they satisfy a difficulty checklist.

The string is a beta header. On Claude Platform, beta headers give access to experimental features and new model capabilities before they become part of the standard API. The polishing loop is the Managed Agents outcomes feature, in which a grader evaluates the agent's work against a rubric and returns feedback for the next iteration. Outcomes are in beta on every model, and this header is the one they require.

The contractor should keep the string and label it in a comment as the required beta header for outcomes.